**`read_only` for memory stores**

`read_only` is the access level to choose when attaching a memory store to a Claude Managed Agents (beta) agent that reads any untrusted input, meaning text that someone outside your team can write. It has to be set on purpose, because the default is `read_write`. The reason for the setting is persistence: later sessions read whatever was saved as trusted memory. The exception is an agent that must write to the store to do its job.